**Triggering `mcp-tunnel-cert-renew` on demand**

`mcp-tunnel-cert-renew` is a CronJob in the Helm install of a Claude Enterprise MCP tunnel. To renew a server certificate issued by the setup component manually, create a Job from it, wait up to 120 seconds for completion, read the log, and delete the Job:

```bash
kubectl -n mcp-tunnel create job renew-now --from=cronjob/mcp-tunnel-cert-renew
kubectl -n mcp-tunnel wait --for=condition=complete job/renew-now --timeout=120s
kubectl -n mcp-tunnel logs job/renew-now
kubectl -n mcp-tunnel delete job renew-now
```

Replace `mcp-tunnel` if your install has another name.